**Halting, hiding output or messaging Claude from a hook**

Any Claude Code hook can control three things through the JSON it returns. To stop processing, it sets `continue` to false; left alone, that field defaults to true. To keep its output out of the transcript, it sets `suppressOutput`, which is false by default. To pass a message to Claude, it fills in `systemMessage`, as in `"systemMessage": "Message for Claude"`. Anthropic's hook-development skill presents this trio as the Standard Output format for all hooks.